Whenever Claude asks to run a shell command that cleans the build folder, Mei would rather approve a narrower version than reject it and retype instructions. She wants the command swapped before it runs.

A Claude Code `PermissionRequest` hook, which runs when Claude Code is about to ask for permission to use a tool, can do this with `updatedInput` in its `decision` object. The field works only with `behavior: "allow"` and modifies the tool's input parameters before execution. It replaces the entire input object, so Mei must send unchanged fields, such as `description`, alongside the modified `command`:

```json
{
  "hookSpecificOutput": {
    "hookEventName": "PermissionRequest",
    "decision": {
      "behavior": "allow",
      "updatedInput": {
        "command": "rm -rf dist",
        "description": "Clean the build folder"
      }
    }
  }
}
```

Claude Code re-evaluates the modified input against deny and ask rules, so her rewritten command is checked against them too.